**`AgentToolContext`: responsibilities and Python import**

`AgentToolContext` serves as the execution context when a self-hosted worker runs tool calls for Claude Managed Agents (beta). It defines the working directory, it defines the path policy, and it is able to download the session's skills. The path policy is a guardrail for the file tools only and does not constrain `bash`. Python code imports the class from the module that also provides `beta_agent_toolset_20260401`, the function returning the standard tools:

```python
from anthropic.lib.tools.agent_toolset import (
    AgentToolContext,
    beta_agent_toolset_20260401,
)
```